**Bug analysis: the effort change that worked alone and failed in company**

Consider a chat backend on the Claude Messages API that uses per-message effort, a beta feature. It changes the effort level mid-conversation by sending a `role: "system"` message with empty `content` and only `output_config.effort` set. Such a message may follow any turn, provided it goes after everything already sent, so the backend appends it right behind Claude's last text reply.

A later release adds a text notice beside it, producing this order:

1. `assistant`: plain text reply
2. `system`: effort only
3. `system`: text notice
4. `user`: new question

The request now returns a 400 error.

**Cause.** The API evaluates consecutive `system` messages as a group. Once message 3 brings content, message 2 loses its freedom and both fall under the content rule. That rule covers `text`, `tool_addition` and `tool_removal` blocks and has two halves. The turn before must be a `user` turn, or an `assistant` turn that ends in a server tool result. Afterward, `messages` must end or an `assistant` turn must come next. This order breaks both halves, since a plain text reply precedes the pair and a `user` turn follows it.

**Fix.** Move the pair behind the new question so that it closes the array: `assistant`, `user`, `system`, `system`.

**Related case.** If the backend also runs tools, the pair can go after the `user` message that delivers `tool_result` blocks, because that message counts as a `user` turn. The gap between an assistant `tool_use` block and the `tool_result` answering it is rejected with the same 400 error.